An inventory assistant for a warehouse has an open conversation whose tool definition was already changed. On Claude Opus 5.6 each new request fails with a "bound to a different conversation" 400 error, and the developer needs that thread to keep going.

The error comes from the prefix check, which confirms that the `system` prompt, `tools` and messages before a returned thinking block are unchanged. The API can be told to drop the failing blocks. Every remaining request in the conversation needs two changes. First, send the beta header `anthropic-beta: thinking-binding-controls-2026-08-01`. Second, put `block_binding` inside the `thinking` field, beside any `display` setting:

```json
{
  "thinking": {
    "type": "adaptive",
    "block_binding": { "prefix_mismatch_behavior": "drop_block" }
  }
}
```

The warehouse thread then proceeds without the reasoning from those blocks. This setting is a stopgap, since dropped blocks can raise output tokens.